**Q: I believe the participant count in the Zoom plugin's event projection sample can't go negative, even with extra "left" events. Is that so, and what else does it track?**

Correct, the count is floored at zero. The `projectEvent` example in the partner-built Zoom plugin (anthropics/knowledge-work-plugins) projects Zoom webhook events into meeting state, meaning it updates a stored record (`current`) as events arrive. `meeting.started` sets the status to `in_progress`, and `meeting.ended` sets it to `ended`. `meeting.participant_joined` adds one participant, while `meeting.participant_left` subtracts one without letting the count fall below zero.

```ts
if (evt.event === 'meeting.started') current.status = 'in_progress';
if (evt.event === 'meeting.ended') current.status = 'ended';
if (evt.event === 'meeting.participant_joined') current.participants += 1;
if (evt.event === 'meeting.participant_left') current.participants = Math.max(0, current.participants - 1);
```